A Go service that calls Claude Models on Google Cloud (Anthropic managed) first fetches the SDK with `go get github.com/anthropics/anthropic-sdk-go/v2`, then imports the package `github.com/anthropics/anthropic-sdk-go/v2/googlecloud`. Building the beta client yields an error value alongside the `*googlecloud.Client`, so the code should check it. The function that produces both is `googlecloud.NewClient`:

```go
client, err := googlecloud.NewClient(ctx, googlecloud.ClientConfig{})
if err != nil {
	return err
}
```